**Q: Sometimes my users just want a video posted, and sometimes they want to sign off on the look first. Do I need two separate Claude agents?**

One tool set can cover both. Take a social media video agent built on the Claude API with `bash` (FFMPEG access for video processing), `generate_image` (images from prompts), `text_to_speech` (text to audio) and `post_media` (uploads to social platforms).

These combinable tools enable simple workflows, such as creating and posting a video about Python. They also enable more interactive experiences, where the agent might generate a sample image first, ask the user whether it works, get approval, and then proceed with video creation. Claude is given a goal and tools instead of a rigid sequence, so it can follow either path.